**Giving a Claude Code skill live data**

A skill often needs current information, such as the list of files a pull request changes, already in its prompt when Claude starts reading. Claude Code can execute a shell command while preparing the skill and swap the result into the text:

```markdown
- Changed files: !`gh pr diff --name-only`
```

The command runs first, and Claude is handed the file names it printed in place of the command text. This feature is called dynamic context injection, and it is written as an exclamation mark followed by a backtick-quoted command: `` !`<command>` ``.